Software ownership at Spotify is organized around many thousands of components, each owned by a particular team that is fully responsible for it. Niklas Gustavsson, Chief Architect and VP of Engineering, said that before Spotify invested in fleet management, its infrastructure for automated changes across repositories, the owning team was in the loop for every change merged to its code. One consequence was that Spotify could in some cases "be a bit sloppy on test automation," since the team could always check every pull request if it needed to.